**Q: Which Claude API call shows me the requests people have made to raise their spend limits? And what order do they come back in?**

Use the List Spend Limit Increase Requests endpoint of the Claude API. It is a GET call to `/v1/organizations/spend_limit_increase_requests`:

```
GET https://api.anthropic.com/v1/organizations/spend_limit_increase_requests
```

Results are sorted with the newest request at the top, so the first entry in the returned `data` array is the most recent one and older requests follow it. If you want to see what came in lately, the first page of results is the place to look, and you don't need to sort the entries yourself to get newest-first order.